# Test plan: mocked error responses for a Compliance API client

Each case feeds the client a canned response from Anthropic's Compliance API (`/v1/compliance/*`) and states the expected behavior.

**Case 1: same type, two statuses.** Return `invalid_request_error` with status 400, then with status 409. The client must treat them differently by reading the status code, since `error.type` is identical. The 409 describes a valid, authorized request blocked by the resource's current state.

**Case 2: clocks disagree.** Return a 429 with `retry-after: 25` and an `anthropic-ratelimit-requests-reset` time 23 seconds away. The client waits 25 seconds, because `retry-after` might include a small safety margin and is the header to honor.

**Case 3: header stripped.** Return repeated 429s with no `retry-after`, as an intermediary might cause. The waits follow this Python sequence:

```python
def fallback_delays():
    delay = 1
    while True:
        yield delay
        delay = min(delay * 2, 60)   # 1, 2, 4, 8, 16, 32, 60, 60, ...
```

**Case 4: settings 404.** For `GET /v1/compliance/organizations/{organization_id}/settings`, return "not found in this organization's hierarchy". The client must not mark the organization as nonexistent. That body deliberately covers an ID outside the key's coverage, an invalid UUID, and an endpoint not enabled for the parent organization. The client checks List organizations, and if the ID is there, it reports that the endpoint is not enabled and that the Anthropic representative should be contacted.

**Case 5: vanished records.** Return 404 `not_found_error` with `Role not found.`, with `Group not found.`, and with the organization message "does not exist or the requester is not authorized to access it". The client compares the `role_id`, `group_id` or `org_uuid` with its list endpoint and with recent Activity Feed records, because roles and groups can be deleted and organizations unlinked from the parent tree.